**Code Review: Renaming a Memory Store on Claude Platform on AWS**

The change under review calls the beta Update a Memory Store endpoint. Its stated aims are to rename the store and to reset its metadata so that only `stage` remains.

```bash
curl https://aws-external-anthropic.$AWS_REGION.api.aws/v1/memory_stores/$MEMORY_STORE_ID \
    -H 'Content-Type: application/json' \
    -H 'anthropic-version: 2026-10-21' \
    -H 'anthropic-beta: agent-memory-2026-07-22' \
    --aws-sigv4 "aws:amz:$AWS_REGION:aws-external-anthropic" \
    --user "$AWS_ACCESS_KEY_ID:$AWS_SECRET_ACCESS_KEY" \
    -H "x-amz-security-token: $AWS_SESSION_TOKEN" \
    -H "anthropic-workspace-id: $ANTHROPIC_AWS_WORKSPACE_ID" \
    -d '{"name": "build-notes", "metadata": {"stage": "live"}}'
```

**Transport: approved.** The regional host, the `--aws-sigv4` signing string, the key pair in `--user`, the session token, the workspace header and the three common headers all match Anthropic's example request for Claude Platform on AWS.

**Metadata: change requested.** This body will not reset anything. The `metadata` parameter applies changes, and any key left out of it keeps its current value. Sending `{"stage": "live"}` adds or replaces `stage` and nothing else. To delete other keys, list each one with `null`. If the store has a key called `legacy`, the body needs `"metadata": {"stage": "live", "legacy": null}`.

**Rename: follow-up needed.** A memory store is a workspace-scoped, named container for agent memories, and attaching it to a session through `resources[]` mounts it as a directory the agent reads and writes. Sessions created after this rename will use the new name for the store's directory under `/mnt/memory/`. Please search our agent instructions for paths built on the old name and update them together with this change.